**Do I have to chop up podcast transcripts before users can ask Claude about them?**

*I have long transcripts plus some papers with figures. I've been sending excerpts because I feared full documents would slow every answer.*

With prompt caching you can send them whole. Complete long-form material, images included, can go in the prompt without increasing response latency. Embed the entire document, cache it, and let users ask questions about it. This works for podcast transcripts, papers, books, documentation and other long content. Keep the cached text and images exactly identical between calls, because a hit requires an exact match.

Coding assistants use the same approach. Keeping relevant sections of a code base, or a summarized version of it, in the prompt improves auto-complete and code base Q&A.